**Q: When an MCP group gets retired, what happens to its docs and channels? I still refer to some of that material and assumed it would all be wiped.**

When the Model Context Protocol (MCP) project retires a group, the group's documentation is archived and its channels are marked inactive. The outcome is the same for both kinds of group. For a working group, which builds concrete solutions, it follows an approved retirement proposal, the completion of all planned deliverables, or a sustained period with no active work. For an interest group, which identifies and discusses problems, it follows a decision by Core Maintainers or Lead Maintainers that the group is no longer active or needed.